To read Security posture results for many linked organizations with one credential, a Compliance API client on Claude Platform needs a Compliance Access Key for the parent organization, which may name any of them. A key made for one organization is limited to that organization. Coverage alone is not sufficient, because `GET /v1/compliance/organizations/{organization_id}/security_posture` also demands a scope. Either `read:org_audit` or `read:compliance_org_data` satisfies that requirement.